**Q: I want to see how an agent can approve the easy cases itself and hand the unclear ones to a person. Does the Claude Managed Agents cookbook have anything like that?**

It does: `CMA_gate_human_in_the_loop.py` in Anthropic's claude-cookbooks repository shows human-in-the-loop approval lanes built with custom tools, and runs in about 3 minutes. It reads the `gate/` directory under `managed_agents/example_data/`, which holds a `policy.yaml` describing approval rules and twelve sample receipts. Together the receipts exercise every branch of the policy. They include clean approves, clean rejects, and a couple of genuinely ambiguous cases, which the notebook's agent should escalate rather than guess about.